**The "absent is not zero" error in Anthropic's Small Business plugin**

Anthropic's Small Business plugin, kept in the knowledge-work-plugins GitHub repository, gives Claude 44 skills spanning finance, sales, marketing, operations and hiring. Many of these skills can read a business's data through connectors, which are links to the owner's other tools. The shared file `small-business/shared/absent-is-not-zero.md` describes what it calls "the single most common way these skills produce a confident wrong answer."

The error begins when a field comes back empty, zero, truncated or untracked, and the skill takes that as information about the business when it is information about the data. The answer looks clean and errs in the direction that hides the problem. The file calls this the worst direction, because nothing appears to need checking.

Nine instances are recorded, from nine different connectors. An aging report cut to the top 10 was read as total receivables of USD 25,907, when the real figure was USD 37,055 and the only 91-day debt was missing. A P&L summary that left out expenses produced a 100% gross margin, although USD 984,591 of expenses sat in the rows below. Four older unprocessed payrolls were read as one payroll due.

These defects appear against real connectors and not against test fixtures, the prepared sample data used in testing. The file's explanation is structural: fixtures are complete by construction, real data has holes throughout, and a hole reads as good news unless the skill has been told otherwise.

The remedy is a pair of questions asked before any figure is reported. What would make the figure look like this if the business were fine? What would make it look like this if the data were broken? A skill that cannot tell the two apart is to say so rather than pick one.